**Memory propagation lag, self-hosted vs cloud?**

For Claude Managed Agents, cloud sessions see each other's memory changes almost immediately, while self-hosted sessions wait on a sync cycle. On a self-hosted environment, the SDK worker `EnvironmentWorker` (Python, TypeScript or Go) keeps a working copy of the store and reconciles it after tool calls, at most once per sync interval. The default interval is 15 s.

Each reconciliation runs in both directions: remote changes land on disk, and files the agent modified are uploaded. A note written by one self-hosted session reaches another running session only when the writer has synced and the reader has synced too, which typically takes well under a minute.